**Adding a thinking budget to an existing Claude Haiku 4.5 request that already sets `tool_choice` and `top_k`. Anything I should recheck first?**

Recheck both. Once extended thinking is on (thinking type `"enabled"` with `budget_tokens`), the Claude API supports just two `tool_choice` settings, `auto` and `none`. If your request uses any other setting, change it to one of those or leave extended thinking off for that call. The sampling parameters are affected too: `temperature`, `top_p` and `top_k` are all limited while thinking is on, so don't assume your current `top_k` value carries over. The specific limits are listed under sampling parameters in Claude Platform's thinking configuration. Extended thinking itself is deprecated and meant for earlier models like this one.